A temporary catch-all is one kind of ephemeral (short-lived) artifact used by the Claude Code team. Kevin Martin's December 16, 2026 article describes an October event at which the team hosted members of the Claude Code community at its office to hear how they used Claude Code and how it could improve. As guests gave feedback, the team had Claude add it to one artifact. By the end of the night everything was in one place, organized by category, so the team could identify common themes and start acting on them.